Not every valuation needs an analysis of past acquisition deals. Such an analysis is called for only if mergers and acquisitions (M&A) are relevant for the sector or company being valued. For that reason, precedent transactions appear as an optional Step 4, following the comparable companies analysis of Step 3, in the Task 3 (Valuation Analysis) workflow of the initiating-coverage skill, part of the equity-research plugin in the anthropics/financial-services GitHub repository.